**Six-slide competitive analysis deck from Claude**

The 6-slide PowerPoint presentation is the deliverable that finishes Claude's competitive analysis workflow. A user asks Claude for a title slide, a market overview with sector growth, a comparative metrics table ranking all the companies, growth trajectory charts showing quarterly revenue trends, a valuation comparison with P/E and PEG ratios, and an investment recommendation slide highlighting the most attractive opportunity. The request comes after the peer data has been retrieved and analyzed.